**Replacing an Agent Proxy CA: pod versus VM**

Where a Claude Code self-hosted Agent Proxy runs changes how you replace one of its certificate authorities (CAs). On a VM, the CA script needs to know the address runners connect to, and the setting that holds it is `PROXY_SAN`. In Kubernetes, the new files reach the proxy through a new Secret that the pod is pointed at, followed by a wait for the rollout. Those files come from running the script with the pod's own values for `DEST` and `OWNER`.